**Q: No "Publish to org" button in Claude for anyone on my team. Bug? How do we get a skill into the org now?**

It's likely a policy choice. When a Claude Team or Enterprise organization has **Publishing** set to "Off," users don't see the "Publish to org" button, which is how they submit skills and plugins to the organization library. The setting is in the "Policy" tab of Organization settings > Plugins & skills.

"Off" doesn't lock out owners: they can still add skills and plugins to the organization directly. If you want users to submit items themselves, ask an owner to switch Publishing to "Requires review" or "Open."